A developer ships a desktop note-taking app whose release build passes through ProGuard. She wants to add Claude summaries but worries that the tool will strip classes that are only looked up at runtime. The Anthropic Java SDK does use reflection, yet it remains usable with both ProGuard and R8.

The reason is that `anthropic-java-core`, the artifact holding the SDK's core logic, is published with a configuration file of keep rules, which tell these tools what to preserve. The standard `anthropic-java` dependency depends on `anthropic-java-core`, so her app receives that artifact with a normal install.

ProGuard and R8 should detect the published rules and apply them automatically, so she doesn't need to begin by writing her own. If it proves necessary for her build, she can also copy the keep rules manually.